**I'm new here. I pay for a personal Claude Max plan and mostly use Claude Code in the terminal. Since that's a developer tool, do I get zero data retention?**

No. Legacy zero data retention (Legacy ZDR), the arrangement in which Anthropic generally doesn't store prompts or responses at rest after the response is returned, does not cover Claude consumer products. Those are the Free, Pro, Max, and Ultra plans. The app you pick makes no difference: on those plans, Claude's web, desktop, and mobile apps are excluded, and so is Claude Code.

Claude Code falls under Legacy ZDR when it's used with API keys from a Commercial organization, one under Anthropic's Commercial Terms of Service, that has the arrangement. For a Max plan, see Anthropic's consumer data retention policy.